Logs from a ticketing company's approval service show employee questions arriving all day, but never the actions Claude is about to take through connected tools. The developer also wonders how to approve three actions that come in one reply.

The company uses Inference hooks, the Claude Enterprise feature that asks an organization's AI security server for an allow or deny verdict. Its questions arrive as `prompt` events because **Check prompts and tool calls** is on by default. That setting is a requirement for `tool_call` events as well, but it is not enough alone: **Validate tool calls** must also be on. Someone with the Owner or Primary owner role can configure that.

Once both are on, `tool_call` fires before any tool call in a response runs. The server answers once per response, so its single verdict applies to all three calls together.